**How do I reach the Verification Portal if our organization is on Claude Platform on AWS or on Google Cloud?**

Both routes go through the Claude Console. On Claude Platform on AWS, sign in to the Claude Console from AWS with the **Admin** role. On Claude Models on Google Cloud (Anthropic managed), open the Claude Console from Google Cloud. From there the step is the same: go to the Grants or Programs page (https://platform.claude.com/settings/grants) and click **Open Verification Portal**. Inside the portal, an admin of the organization that creates your user profiles can accept the Platform Zero Data Retention terms under **Programs**. The Google Cloud route here is for the Anthropic managed offering.